**If I turn off Claude's monthly recap, do I lose my quiet hours or my old chats?**

Neither is affected. You turn the monthly recap off by disabling **Generate memory from chats** in **Settings > Your Claude** (**Settings > Memory** in the older Settings layout). Turning the recap off leaves your chat history in place, along with any break reminders or quiet hours you've already set in **Settings > Wellbeing** (**Settings > Time and focus** in the older Settings layout). Be aware that the time you have Claude open is still recorded even when the recap is off.